Message threads, the Messages API beta feature in which the API keeps a Claude conversation between requests, have two time limits to know. An application should plan for a thread to expire 5 minutes after the last response that the API stored. Separately, the API deletes every thread no more than 1 hour after its last use.